**Checklist before I write an agent that reasons and uses tools**

*I've used tool calling on the Claude API, and I've used thinking, but never both at once. What has to be in place (Python)?*

Three things. First, each request carries both `thinking` and `tools`:

```python
response = client.messages.create(
    model="claude-opus-5-6",
    max_tokens=16000,
    thinking={"type": "adaptive", "display": "summarized"},
    system=SYSTEM,
    tools=[get_record],
    messages=messages,
)
```

Here `get_record` is your tool definition and `SYSTEM` is your system prompt. Second, your program needs a loop that runs every tool call Claude makes and sends the result back. Third, the `messages` history has to hold each assistant response in full, including its thinking blocks:

```python
messages.append({"role": "assistant", "content": response.content})
```

The third piece is strict: the API returns a 400 error if the loop edits or rebuilds thinking blocks.